**What exactly are these files that appeared in my bucket after the EFS test calls? I figured they were the transcripts.**

They're Sealed Safety Data, not Transcripts. When you check Enterprise Frontier Safeguards (EFS, in beta) on Claude Models on Google Cloud (Anthropic managed), the objects that follow your test requests belong to that one kind of data. They don't show whether Transcripts or Safety Cases (the cases that your team reviews under EFS) arrive, so don't read them as proof that all EFS data is being delivered.

The Claude Console has a separate check for where those two are set to go. On the Workspaces page, select the workspace and confirm that **Cases, transcripts** under **Data retention** shows your bucket. If it's missing or shows anything else, contact your Anthropic account team before you send real traffic.